**The "By group/tier" tab in Claude Enterprise spend limits**

The "By group/tier" tab is where an admin of a Claude Enterprise organization gives a group a per-user monthly spend limit. It sits under Spend limits on the Organization settings > Usage page. After opening the tab, the admin clicks "+", selects a group, adds a custom limit and finishes by clicking "Add spend limit." Group spend limits apply only to organizations on usage-based billing.